A podcast production agent fetches a transcript, looks up timestamps, drafts show notes and schedules the episode. Some steps are mechanical and others take judgment. Its Python logger assumes that reasoning arrives with every Claude response, and it breaks partway through some runs.

Adaptive thinking on the Claude API, available on models such as `claude-opus-5-6`, fits work like this because the decision to think starts over for every request. In a tool loop, where Claude calls a tool, receives the result and continues, thinking can come before the first call, after any result, or never. A response with no thinking block is normal, and the code must accept both kinds.

Checking each block's type avoids the assumption:

```python
for block in response.content:
    if block.type == "text":
        print(block.text)
```

Here `response` is the value returned by `client.messages.create` in the Python SDK.